**Q: Curious what standing instructions Claude Fable 5.2 runs with when I chat with it on claude.ai. I assume that's kept secret?**

It's public. Those standing instructions are called a system prompt, and Anthropic publishes the one that Claude Fable 5.2 uses on claude.ai and in the Claude apps. You'll find it in the Claude Platform release notes, in the part devoted to system prompts, where Claude Fable 5.2 has its own entry. Note the scope when you read it: the published text is the system prompt for claude.ai and the Claude apps. It's also a different document from the system card, which reports safety evaluations and deployment decisions.